`Authorization: Bearer <token>` is one of two header forms for sending a bearer token (an Amazon Bedrock API key) in a direct HTTP request to Claude in Amazon Bedrock. The alternative is the `x-api-key` header. Use either:

```http
Authorization: Bearer <token>
```

```http
x-api-key: <token>
```

The token takes the place of signing, so omit the request-signing parts, such as the `x-amz-security-token` header and cURL's `--aws-sigv4` and `-u` options.